**Once an organization starts returning repeated 404s in our Compliance API Security posture job, should I drop it from the loop and delete its open items?**

Keep it in the loop. When an organization has returned a 200 from the Security posture endpoint and then returns a 404 on several runs in a row, resolve its unresolved mismatches and its placeholders (the records standing in for what your SIEM store or the endpoint lacks) with no review. This handling is the same whatever caused the 404s. Continue calling the endpoint for that organization, and if it returns a 200 again, reopen those placeholders and mismatches. Separately, have a person look into the 404s once, starting with whether the Security posture page was turned off for the organization.